**`url` plugin source**

The `url` plugin source in a Claude Code `marketplace.json` fetches a plugin from any git repository by its address. The `url` field is a full git URL starting with `https://`, `http://`, `file://`, or `git@`, and `owner/repo` shorthand isn't accepted. Because a `.git` suffix isn't required, Azure DevOps and AWS CodeCommit URLs work as written.

```json
{
  "name": "formatter",
  "source": {
    "source": "url",
    "url": "https://gitlab.example.com/your-group/formatter.git",
    "ref": "main"
  }
}
```